A developer building a claims-checking script works in the terminal with Claude Code. Every time a Medicare rule comes up, she switches to a browser, finds the policy and pastes fragments back into her session.

The CMS Coverage integration brings Medicare Part B coverage policies into Claude Code as a plugin. She first adds the marketplace and then installs the plugin from it:

```
/plugin marketplace add anthropics/healthcare
/plugin install cms-coverage@healthcare
```

Next she restarts Claude Code and verifies that the server is connected:

```
/mcp
```

From there Claude can search coverage determinations and billing articles in the CMS Medicare Coverage Database. The integration leaves out Part D prescription drug formularies and Part A inpatient hospital coverage, and connecting to the server means agreeing to abide by any applicable third-party license agreements.